**Keys in a Claude Approvals policy file**

```yaml
version: 1
mode: observe
rules:
  - purpose: "A change takes two people, and Claude doesn't approve."
    paths: ["**"]
    verdict: { claude: comments, seats: 2 }
    advisory: [claude/code_review]
```

In this `.claude/approvals.yml` for Claude Approvals (a GitHub pull request check in public beta on Team and Enterprise plans), `mode: observe` starts the policy in observe mode, where it isn't enforced. `purpose` says why the rule exists. `paths` names the files that the rule matches, and `"**"` is every file. `seats: 2` asks for two people, one of whom can be the author. `claude: comments` means that Claude doesn't approve. `advisory: [claude/code_review]` keeps automatic Code Reviews.